# Decision Guide: Choosing Models and Tracking Usage in Claude Code

This guide matches common goals to the behavior that Claude Code gained in versions 2.1.149, 2.1.152 and 2.1.153.

**You want a model to become your default.** Run `/model` and make a selection. As of 2.1.153, the choice is saved as the default for new sessions, the same as in the IDE.

**You want a different model for this session only.** Press `s` in the model picker. This reversed the arrangement of 2.1.144, where `/model` affected only the current session and `d` set the default.

**You customized the picker's keybinding.** Edit keybindings.json and rename `modelPicker:setAsDefault` to `modelPicker:thisSessionOnly`. The rename is needed because 2.1.153 replaced the `d` action with `s`.

**Your primary model might not be found.** Configure `--fallback-model`. Starting with 2.1.152, Claude Code switches to that model for the rest of the session when the primary model is not found, where it previously failed every request.

**You want to use auto mode.** Version 2.1.152 removed the requirement for opt-in consent.

**You want to know what is consuming your limits.** Run `/usage`. Since 2.1.149 it breaks limits usage down by category: skills, subagents, plugins and per-MCP-server cost.

**You need to report a problem from early in a long session.** Use `/feedback`. Version 2.1.149 made its reports include the conversation that happened before context compaction, which makes issues from earlier in long sessions easier to triage.